**Teaching Claude structured development methods**

Developers who want Claude Code to follow structured software development methodologies can find a plugin built for that aim in the Claude marketplace. It covers four areas named in its tagline: test-driven development (TDD), debugging, collaboration patterns and proven techniques. The plugin is Superpowers, which its marketplace page presents as a core skills library for Claude Code and as a comprehensive skills framework.